Marisol has just moved to a new town for a nursing job. She doesn't know a plumber, a place to eat after a late shift, or any of the shops near her apartment, and she already uses Claude for everyday questions. She wonders whether Claude can help her find businesses around her.

The Yelp plugin covers this need. It is listed in the Claude marketplace at claude.com/marketplace/plugins/yelp, and its stated purpose is to help people discover and connect with local service professionals, restaurants and other nearby businesses. Those three groups match Marisol's list: a plumber is a service professional, her late dinner calls for a restaurant, and the shops are other nearby businesses. To get it, she opens the listing and selects "Add to Claude", a link that opens in a new tab.